**Two of our services create Claude API user profiles. One lowercases and trims emails before hashing, and the other doesn't. Is that a problem?**

Yes, it undermines what the hashes are for. `email_hash` and `name_hash`, both in a user profile's `external_user_details`, let Anthropic see which of your user profiles share an email address or a name. Only values computed the same way match, so one address processed by your two services can yield hashes that don't line up.

You compute these values yourself, and the choice of function is yours. Pick one, use it for every user profile, and make both services treat case and whitespace identically, for names as well as for email addresses.